**How to write a stream aggregator for the Anthropic C# SDK**

An aggregator folds the events of a streamed Claude API response back into complete content. These steps follow CLAUDE.md, the contributor guide of the anthropics/anthropic-sdk-csharp repository.

1. **Key state by `Index`.** Keep and flush each content block's state using the event's `Index`, not by treating "everything accumulated so far" as the block.
2. **Pass whole blocks through by default.** Some blocks have no deltas (incremental updates) and arrive complete in `content_block_start`. Examples are `redacted_thinking` and the results of server tools and MCP tools, and new block types keep appearing.
3. **Collect delta-only fields.** The start block does not hold everything. A thinking block's `signature`, for example, arrives only as a delta.
4. **Rebuild tool input.** Blocks of type `tool_use`, `server_tool_use` and `mcp_tool_use` open with `input: {}`. The real JSON follows as `input_json_delta` fragments that must be folded back into the block, and it may be truncated if the stream stops early.
5. **Merge usage carefully.** The cumulative usage fields on `message_delta` are nullable, so a null there must not replace a value from `message_start`.
6. **Tolerate the unknown.** A response can hold enum values, block types and fields that this SDK version does not model. Enumerate the cases you handle and let the rest through untouched, because an exception in streaming or middleware code tears down the caller's response.
7. **Match the existing shape.** Give the aggregator a `CollectAsync` extension like `SseAggregatorExtensions`.

The same rule about shape covers Microsoft.Extensions.AI (MEAI) code. Passthroughs use `AdditionalProperties[nameof(Tool.X)]`, per-content options use keys prefixed `anthropic:` as `WithCacheControl` does, and MEAI values are serialized through `AIJsonUtilities.DefaultOptions.GetTypeInfo(...)` instead of by reflection.